`expires_in`, the lifetime that an authorization server reports for an access token, decides whether Claude Tag federated agent access caches that token. When `expires_in` is missing or shorter than 5 minutes, the token is used for one request. When it is longer than a day, the token isn't cached either, so every request goes to the token endpoint. Only values between 5 minutes and 1 day allow reuse. This is current behavior and may change.